**Two `.env` files need the new server key**

During an upgrade of self-hosted Claude Managed Agents on Docker Compose, the old release and the new release each have an `.env` file, and a replacement server API key goes in both as `CMA_SERVER__API_KEY`. The restart happens in one place: run `docker compose up -d` in the Compose directory of whichever release is running, which is the new directory after an upgrade. Once clients have the key, bring them and your own workers back up.